`option.WithHeader(name, value)` works at two scopes in the Anthropic Go SDK. On the client, the header goes out with every Claude API request that the client makes. On a single call, the same header name with a new value overrides the client's value for that request.

```go
client := anthropic.NewClient(
	option.WithHeader("X-Some-Header", "custom_header_info"),
)

message, err := client.Messages.New(context.TODO(), params,
	option.WithHeader("X-Some-Header", "some_other_custom_header_info"),
)
```

With `params` as an `anthropic.MessageNewParams` value, this call sends `X-Some-Header` as `some_other_custom_header_info`.